**Continue with Claude stays off until Anthropic enables it**

The dialog box with **Continue with Claude** belongs to sign-up from your connector, a beta feature, and it's off for a listing until Anthropic turns it on. When it fails to show up, verify that step before anything else. In the Claude Console, the **Sign-up with Claude** column in the connector's row reads **Live** for an enabled box. If Anthropic enabled it under 2 hours ago, give it more time and retry.